**Exceptions in the helpers of Anthropic's Python SDK**

Hand-written helpers in the anthropics/anthropic-sdk-python repository often have to react to failure. The repository's contributor guide, CLAUDE.md, limits what they catch, what they may infer from an exception, and what an exception may contain.

A retry loop in a helper catches `TRANSIENT_ERRORS`, which comes from `lib/_retry.py`. It does not catch `Exception`. The reason given is that the broad class would also retry programming errors, so a bug would be run again as though it were a temporary failure.

Once an exception is caught, its wording is off limits as a signal. The guide says never to tell cases apart by matching text in a `TypeError` or any other exception, because that text changes without notice.

A related question is how to learn what a callable accepts. The preferred design types the input and branches on the type. Reading the callable's signature is sometimes needed for backwards compatibility, for example with a callback written before a parameter existed. `accepts_force_refresh` in `lib/credentials/_cache.py` is such a case. Contributors who need this use `signature_without_evaluating_annotations` from `_utils` and avoid `inspect.signature`.

The contents of an exception are restricted as well. Secrets must be kept out of exceptions, and the same goes for logs and reprs. A body returned by a token endpoint passes through `_redact_body`, and a token is stored in `SecretStr`. Code that reports a failed token exchange is a place where this matters, since the endpoint's body is the material that has to be redacted.